**Setting a minimum value on a tool argument**

*Python Agent SDK, `tool()` decorator. I want `count` to be an integer of at least 0, and only `text` to be mandatory. How?*

That counts as complex validation, and the form meant for it is JSON Schema. The `input_schema` argument of `tool()`, the decorator that defines MCP tools, accepts a JSON Schema dict directly:

```python
{
    "type": "object",
    "properties": {
        "text": {"type": "string"},
        "count": {"type": "integer", "minimum": 0},
    },
    "required": ["text"],
}
```

Under `properties`, `text` is declared as a string and `count` as an integer with `"minimum": 0`. The `required` list names only `text`. For tools without complex validation, the simple type mapping such as `{"text": str, "count": int}` remains the recommended form.